A developer on a real-estate listing writer has decoded her service's identity token and is looking at a block of JSON. She doesn't know which fields decide whether the Claude API will let the service in.

The token is a JWT-SVID, the signed JSON Web Token that SPIRE issues to a workload. For Workload Identity Federation with Anthropic, she checks three claims:

- `iss` should be the OIDC Discovery Provider URL registered as the federation issuer, for example `https://oidc-discovery.prod.example.com`. In SPIRE this value comes from the `jwt_issuer` server setting.
- `sub` should be the workload's SPIFFE ID, such as `spiffe://prod.example.com/ns/inference/sa/worker`. The federation rule's `subject_prefix` is matched against it.
- `aud` should contain `https://api.anthropic.com`, the audience supplied when the token was fetched.

Once all three look right, she moves on to running an Anthropic SDK sample that performs the token exchange.